dati-dello-studio is a skill in the Plintify plugin for Claude, a plugin devoted to Italian construction documentation. It explains how to read the firm's data (the studio's data) when Plintify is connected to Claude. The plugin's marketplace listing says tools are available in that case, among them `elenca_documenti`, `cerca_nei_documenti`, `leggi_documento`, `elenca_fonti_di_prezzo` and `cerca_voci_di_prezzo`.